"We already handle declined requests," says the lead of a security-awareness training platform, pointing at the function that writes quiz questions with the Claude API. Empty lessons still show up. An audit finds four more places that call Claude: a handler that retries failed calls, a nightly worker that builds lesson packs, a subagent that checks answers, and a summarizer that runs inside one of the agent's tools.

A refusal is a request declined by a safety classifier, returned as HTTP 200 with `stop_reason` set to `refusal`. Fallback sends the same request to another model. Coverage on the quiz function doesn't extend to the other callers. On Claude Platform, retry handlers, background workers, subagents, and model calls inside your tools each need a fallback of their own. The team lists every call site and adds fallback to all five.